**Q: I remember Claude Code drafting a feedback report that I could look over and then send. Which tool do I allow in my permission rules to get that back?**

No permission rule will bring it back, because the tool behind that behavior no longer exists. It was called `SendFeedback`, and it was removed from Claude Code on December 7, 2026. Before its removal, `SendFeedback` did what you recall: it drafted feedback reports, which you then reviewed and sent yourself. Permission rules refer to Claude Code's tools by their exact names, so a `SendFeedback` entry written today would name a tool that has been taken out of the product.